**I figured a clean daily run re-proves our whole Access Transparency history. Does it cover last year's events too?**

Only if the run reads them again. Whenever a verifier of the transparency log (beta) re-reads an event that it already verified, the Activity Feed must serve that event with the same index and the same leaf bytes as before, the leaf being the log entry rebuilt from the event. This comparison reaches no further than the events that were re-read, so a run limited to recent events re-checks just those.

To cover older events, take the copies you saved when you first verified them and verify those copies again.